**I may have mistyped the URL for the Compliance API's Security posture results. Would the 404 look different if the path were wrong rather than the organization?**

No. A request to a path that does not exist gets the same body as every 404 `not_found_error` from `GET /v1/compliance/organizations/{organization_id}/security_posture`, and those 404s all match each other. The body cannot separate a typo from a bad organization ID or an availability problem, so compare your path with the one above and check the other causes yourself.

Two handling rules apply whatever the cause turns out to be. Do not retry at once. Also record the organization's result as unknown, because a 404 does not mean that the organization has no failed security controls.